Ravi keeps an inventory of the developer tools his startup uses, with a column for who wrote each one and another for its release number. One row is still blank: the tool that reviews pull requests with several agents at once.

That tool is the Code Review Plugin, found at `plugins/code-review` in Anthropic's claude-plugins-official repository on GitHub. Its README names Boris Cherny as the author and lists the version as 1.0.0.

For the description column, Ravi can note that the plugin provides the `/code-review` command, which launches four parallel agents to review a pull request and filters out issues below a confidence score of 80. The `/plugins` folder that holds it contains internal plugins developed and maintained by Anthropic.